**Q: We've turned on Smart Recording and Meeting Summary in Zoom. I'm assuming we still have to get the OAuth scopes granted before the Zoom MCP server is usable. Do I have that right?**

You do. Smart Recording and Meeting Summary are Zoom AI Companion features, and the zoom-mcp skill in the Zoom plugin for Claude treats features like these as prerequisites for useful semantic retrieval and recap-linked content through Zoom's Model Context Protocol (MCP) server. The skill also states that they do not replace the required OAuth scopes.

These are two separate requirements. The AI Companion features are needed for semantic retrieval and recap-linked content to be useful, and the required OAuth scopes are still needed as well. Zoom MCP advertises its supported scopes through OAuth protected-resource metadata.